A salesperson at a brokerage reads a figure of 1,250 in an analyst's spreadsheet and cannot tell whether it means thousands or millions of dollars. He also cannot see which cells he is allowed to change.

The professional formatting standards for Task 2 (Financial Modeling) of the initiating-coverage skill, in Anthropic's GitHub repository anthropics/financial-services, address both problems. Units must be clearly labeled, $ thousands vs. $ millions. Color coding must be consistent: blue text marks hardcoded inputs that a user can change, black text marks formulas and calculations, and green text marks links to other sheets.

The same standards ask for clear headers and labels, proper borders and shading, named ranges for key cells, and grouped rows for collapsibility. In a model that follows them, he would read the unit label first and then edit only the blue cells.